**`client.Organization.Federation.Issuers` in the Anthropic Go SDK**

`client.Organization.Federation.Issuers` is where the Anthropic Go SDK (anthropic-sdk-go) keeps its methods for federation issuers. `New` calls POST /v1/organizations/federation_issuers, and `List` calls GET on that path. `Get` (GET) and `Update` (POST) take a `federationIssuerID` string and use /v1/organizations/federation_issuers/{federation_issuer_id}. `New`, `Get` and `Update` all return `*anthropic.FederationIssuer`.

```go
// newBody:    anthropic.OrganizationFederationIssuerNewParams
// query:      anthropic.OrganizationFederationIssuerListParams
// updateBody: anthropic.OrganizationFederationIssuerUpdateParams
created, err := client.Organization.Federation.Issuers.New(ctx, newBody)
page, err := client.Organization.Federation.Issuers.List(ctx, query)
issuer, err := client.Organization.Federation.Issuers.Get(ctx, federationIssuerID)
updated, err := client.Organization.Federation.Issuers.Update(ctx, federationIssuerID, updateBody)
```